**My coding agent keeps skipping tests, so I want stricter instructions. Do I have to create a whole new agent in Claude Managed Agents? Using Java.**

Creating another agent isn't needed. Update the existing one with a new system prompt and read the version off the result:

```java
var updatedAgent = client.beta().agents().update(agent.id(), AgentUpdateParams.builder()
    .version(agent.version())
    .system("You are a helpful coding agent. Always write tests.")
    .build());
System.out.println("New version: " + updatedAgent.version());
```

Here `agent` is the object you already hold from the beta agents API, and `.system(...)` carries the replacement prompt. Because the update changes the agent, it produces a new version, and the earlier version stays unedited. Read the new number from `updatedAgent`, the returned object. Add the import `com.anthropic.models.beta.agents.AgentUpdateParams`.